**Seeing how much each chat project was used**

An administrator who wants a day's activity figures for every chat project in the organization needs two things first: a Claude Enterprise plan and an API key with the `read:analytics` scope. With both in place, the Claude API can supply per-project metrics, ordered by project ID and split into pages that are fetched with a cursor. The request goes to `GET /v1/organizations/analytics/apps/chat/projects`, a beta endpoint named Get Chat Project Usage.